**Why a nested Java schema class needs `static`**

A Java class that describes the shape of Claude's structured outputs has two valid forms: a top-level class or a `static` nested class. A non-static inner class doesn't work, because the response JSON has to be turned into an instance of the class, and the deserializer is unable to create instances of such inner classes. That deserializer, used by the Claude Java SDK, is the Jackson Databind library, package `com.fasterxml.jackson.databind`.